An Anthropic telemetry destination can hold a byte limit for span content that is not yet in effect. This happens while `traces.content_mode`, the setting for what exported spans contain, is `metadata_only`: the stored number is retained, and it starts to apply only when the mode is `content`. The reference for the `anthropic_beta_telemetry_destinations` data source in the Anthropic Terraform provider documents this behavior for the attribute `items.traces.max_content_bytes`.